A nightly export job written by Amara, a data engineer at a university, copies her organization's key configurations into a reporting table. The job guesses that it has finished whenever a batch looks short, and she would prefer a clear stop signal.

The response of the Claude API's beta List External Keys endpoint (`GET /v1/organizations/external_keys`) provides one. It has two top-level fields. `data` is an array of `BetaExternalKey` objects, the external key configs on the current page. `next_page` is either a string or null: a string is an opaque cursor for the following page, and null means that there are no more results.

Amara rewrites the loop around those two fields. The job saves every object in `data`, then reads `next_page`. When it holds a string, the job requests the endpoint again with that value as `?page=`. When it is null, the export ends.